A board-game rules assistant has two wishes on its list: each agent's model calls should run in a place the team chooses, and a question that gets declined should still have a chance at an answer. The team runs self-hosted Claude Managed Agents and hasn't yet picked the inference provider, the service that answers the server's model calls.

Both wishes point to one `inference.provider` value: `anthropic`, the Claude API. Only there can an agent pin its inference region with `inference_geo`, and only there does server-side model fallback let another Claude model answer a request that a safety classifier declines. On `bedrock`, `vertex`, `foundry` or `gateway`, the server refuses requests that set `inference_geo`, and a declined request ends the turn with a refusal.

One agent can't count on both by default, because the server doesn't request fallback for agents that pin a region.